A seller holding a supplier price list, a spreadsheet or a table pasted into chat can say "update prices from this file" to have that data checked against a Horoshop (Хорошоп) catalog. Prices, stock and new products are updated only after the seller's approval. The skill responsible is import-price-list, part of Store Manager for Horoshop by MakeBox in the Claude marketplace.